**A deletion in the feed may be half of a sign-in**

Seeing that a Claude Tag credential was deleted doesn't always mean that someone set out to remove it. If the Activity Feed also records another credential being created, the two changes together can be a secret that was replaced by signing in. Claude Tag records a sign-in that way for credentials of the `mcp_oauth` kind. An alert on deleted credentials should account for this pairing. Claude Tag's API is a beta offered to Claude Enterprise organizations only.